`How should Claude work in channels with guests` is a Claude Tag setting on a scope (Slack as a whole, a workspace or a channel). It decides whether Claude Tag, Claude working in a team's Slack channels, operates where a Slack guest is present. In any channel that includes a guest, Claude Tag is off unless the setting is `Channel only` or `Full access`; the default is `Restrict`. Both permissive options let the guests read what Claude Tag posts in the channel.